**Reading the `AllowAnthropicCMEKCrypto` statement field by field**

Claude Platform can use a customer-managed encryption key (CMEK) that you keep in AWS KMS. The key policy created during setup lets every workspace in your Anthropic organization use that key. An optional condition narrows this to named workspaces, and a workspace left off the list can't use the key. The narrowed statement looks like this:

```json
{
  "Sid": "AllowAnthropicCMEKCrypto",
  "Effect": "Allow",
  "Principal": {
    "AWS": "arn:aws:iam::915198916910:role/anthropic-cmek-client-us"
  },
  "Action": ["kms:Encrypt", "kms:Decrypt"],
  "Resource": "*",
  "Condition": {
    "StringEquals": {
      "kms:EncryptionContext:anthropic:org_uuid": ["<ORGANIZATION_UUID>"]
    },
    "StringEqualsIfExists": {
      "kms:EncryptionContext:anthropic:compartment_uuid": ["<COMPARTMENT_UUID>"]
    }
  }
}
```

- **`Principal`** names who receives the permission: the role `anthropic-cmek-client-us` in AWS account `915198916910`.
- **`Effect` and `Action`** grant two operations, `kms:Encrypt` and `kms:Decrypt`.
- **`Resource`** is `"*"`. Workspaces are not named here; they appear under `Condition`.
- **`StringEquals`** checks `kms:EncryptionContext:anthropic:org_uuid` against your Anthropic organization ID.
- **`StringEqualsIfExists`** checks `kms:EncryptionContext:anthropic:compartment_uuid` against compartment IDs, the values by which the policy identifies workspaces.

The two condition keys use different operators, and each belongs with its own key as shown. Both keys take an array. The template holds a single `<COMPARTMENT_UUID>` placeholder, but the array should contain the compartment ID of every workspace that uses the key, so a key shared by three workspaces has three entries. The two placeholders are the only values you fill in.

One exception applies: a key that already protects data needs one more statement beyond the one examined here.